A pet-training coach app runs each owner's chat on a message thread. One answer about leash pulling ends unfinished with no token, and the developer isn't sure whether to stay on the thread or rebuild the chat.

Under Resumable Messages (Claude Platform, beta header `resumption-2026-10-08`), the choice depends on what changes. If the app does nothing except add a `user` message, it can send that on the thread. For any other recovery of the tokenless turn, it sends the whole conversation in a new create request.

A fallback covers the first path. Should the request that adds the `user` message come back with `thread_not_found`, the app likewise sends the full conversation in a new create request, so it needs the conversation available on its side.